A release engineer named Tobias wants Claude Code to check back on a slow build after a short pause. He asks for a follow-up in ten seconds, yet the check arrives a full minute later, and he wonders whether something is stuck.

Nothing is broken. The tool at work is `ScheduleWakeup`, whose input type appears in the TypeScript Agent SDK. It schedules a one-shot wake-up, meaning that the given `prompt` fires once after a delay. The self-paced `/loop` command in Claude Code is backed by this tool.

The runtime clamps `delaySeconds` to a range of 60 to 3600 seconds. Tobias's request for 10 seconds therefore becomes 60. The ceiling works the same way: a request for a two-hour delay is held to 3600 seconds, which is one hour. To get the timing he asks for, Tobias picks a delay inside that range.